A school's vice principal, Grace, has drafted the term's exam schedule with Claude. Two department heads need to rewrite parts of it, several teachers should only leave feedback, and the office staff just need to read it. Giving everybody the same access would suit none of them.

Doc artifacts in Claude, which are documents Claude creates next to a chat, have per-person access. Once the doc is ready to share, Grace adds teammates from her organization and chooses how much access each one has. The range runs from viewing and commenting up to updating and editing the doc.

She gives the department heads editing access, lets the teachers comment and sets the office staff to view. Sharing options depend on her Claude plan, so she should check what it includes.